Valuation analysis, chart generation and report assembly all build on work done earlier in an equity research initiation report. Because Tasks 3-5 have these dependencies, Claude is instructed never to run them until it has confirmed that their required inputs exist, and more generally to check prerequisites ahead of every task. These execution rules come from initiating-coverage, a five-task skill in Anthropic's GitHub repository anthropics/financial-services.